**Q: What skills does Claude Academy's AI Fluency for Scientists actually teach?**

A: The course, which is in beta, names three things you will be able to do by the end. First, you can get help analyzing sensitive data without sharing the data itself. Second, you can ask for answers that you are able to check, with the code, the assumptions and the sources shown alongside the result. Third, you can hand off a whole workflow to an AI and then test whether the result deserves your trust. These skills are aimed at working life scientists, and most of the 40 lessons are hands-on exercises in Claude.